**Q: Our review workflow is installed and it commented on most PRs, but my draft got nothing. Is something misconfigured?**

Probably not. With the pull request review workflow that `/install-github-app` offers during quick setup of the Claude Code GitHub Action, Claude posts each review on the pull request itself, which is what you saw on the others. Claude also skips some pull requests, and drafts are one example.

A missing review on a draft is therefore expected behavior. Drafts aren't the only kind of pull request that can be skipped, so an occasional pull request without a review doesn't by itself mean that the workflow is broken.